`/demand-received` is a skill in the litigation-legal plugin of Anthropic's claude-for-legal GitHub repository that triages demand letters sent to a company's in-house counsel. At its response-options step, the skill tells Claude to present 3-4 options, each with its tradeoffs, and then to recommend one and be specific about why. Four options are defined: A is a substantive response, B is a holding letter, C is a settlement response, and D is "ignore + preserve."